**Questions on setting up a Claude Managed Agent with MCP tools (Ruby SDK)**

**Can one agent use the agent toolset and an MCP server's tools together?**
Yes. `tools` on `client.beta.agents.create` is an array, so it can hold an `agent_toolset_20260401` entry and an `mcp_toolset` entry, the latter standing for the tools of an external MCP server.

```ruby
tools = [
  {
    type: "agent_toolset_20260401",
    default_config: {permission_policy: {type: "auto"}},
    configs: [
      {name: "web_fetch", enabled: false},
      {name: "web_search", enabled: false}
    ]
  },
  {type: "mcp_toolset", mcp_server_name: "github"}
]
```

**What do `default_config` and `configs` do there?**
`default_config` sets the agent toolset's default permission policy, `auto` in this case. `configs` adjusts individual tools by name, and the two entries shown switch off web fetching and web search.

**How does the `mcp_toolset` entry find its server?**
By name. The value `"github"` has to match the `name` of a server declared in the same create call:

```ruby
mcp_servers = [
  {type: "url", name: "github", url: "https://api.githubcopilot.com/mcp/"}
]
```

**How do I find an environment for the session?**
A session is created with an `environment_id`. To see what is available, list the environments, or fetch one whose ID you know.

```ruby
environments = client.beta.environments.list
env = client.beta.environments.retrieve(environment.id)
```

**Does the server's access token go in `mcp_servers`?**
No. It goes in a vault, a credential store that you attach by passing `vault_ids: [vault.id]` to `client.beta.sessions.create`.